A subtitle-timing agent for a film studio needs to tell Claude, after some tool calls, how many scenes remain. The note matters for the moment only, yet deleting it later would alter the history and break preserved thinking, the Claude API check that what precedes a replayed thinking block is unchanged.

Two append-only forms keep the check passing. With the beta, append a turn-scoped `role: "system"` message carrying `clear_at: "next_user_message"` after the tool results. Without the beta, put the note in a text block after the `tool_result` blocks. In both cases every earlier copy stays where it was; the app never removes one.

One model-specific warning applies: on Claude Sonnet 5.5, do not send either form after every tool result.